A managing editor at a trade magazine wants her writers to judge Claude's output carefully. Before she writes any guidance, she would like to hear how other people describe that kind of judgment in their own work, and how many were asked.

"Anthropic Education Report: How people check Claude's work" fits her question. For this report, Anthropic asked 129 Claude Academy participants what discernment looks like when they work with Claude. Discernment is one of the four Ds of the AI Fluency framework, along with Delegation, Description, and Diligence. The editor can find the report in Claude Academy's "Collaborating with AI" collection, and she should describe its respondents as Claude Academy participants when she quotes it.